# Questions and answers on who decides what in openshell-policy

**What is openshell-policy?**
It is a reference in the anthropics/claude-quickstarts repository for limiting the network access of Claude Managed Agents sessions whose tools run in NVIDIA OpenShell sandboxes. Each kind of agent is a profile.

**Which decisions stay with people?**
A person signs the boundary, `ceiling.yaml`, using `agentpolicy ceiling sign`; drafting it with Claude is a natural front end, but the signature is human. A person also merges the diffs from `shrink`, which revokes unused grants, and `promote`, which carries accepted changes into the next run. Both diffs are proved.

**What happens between signing and merging?**
Agents start from `base.yaml` plus an empty `policy.yaml` while their denials are captured. `grow` first proves every candidate policy against base + ceiling, and a Claude reviewer, enabled with `review.mode: claude`, can then approve, narrow or reject.

**How is the outcome held in production?**
It is frozen with `proposals: false`, `check` running in CI, and the proofs the dispatcher performs.

**How does progress carry over between sessions?**
Four things preserve it: each profile's `policy.yaml`, the ledger, promotion with session ids generalized, and `revoked.txt`.

**Does the ceiling cover an agent's MCP servers or web tools?**
No. That traffic bypasses the sandbox, and what is not governed is not admitted. If a session's resolved agent has MCP or web tools, the session gets no worker unless the profile accepts them.

**How can these decisions be traced afterwards?**
`state/ledger.jsonl` records decisions, grants, promotions, shrinks and dispatches with their proof results and policy digests. It connects to session transcripts and to the OCSF records of sandbox decisions by session id, found in sandbox labels, in `unmapped.managed_agents_session_id` and in the ledger. Linking per tool call is not yet possible.